Matching or beating Opus 5 at High effort did not require a high setting on the newer model: Anthropic's coding and knowledge-work evaluations recorded that result at Medium. Turning effort up brings longer thinking and greater cost, and the work is not always better for it. Anthropic's advice is accordingly to reserve High for cases where Medium stalls and otherwise to start at Medium, which is the default for Claude Opus 5.5.